The Theme examples plugin needs a version of Claude Desktop that draws a mod's backdrop behind the chat. Where no window has said that it draws one, every command still answers. In that situation, applying a theme, previewing a theme or typing `/fireworks` adds a note that this window may not draw themes yet. A theme applied to the project is saved all the same.